**Modeling our commit burn-down: which bucket does Claude go in?**

*I keep the FinOps forecast for our Google Cloud spend commitment. An engineering team is adopting Claude Models on Google Cloud (Anthropic managed), and I need to know whether to treat it as outside spend or include it.*

Include it, and model it like the rest of your Google Cloud Marketplace purchases. The offering is the Claude API run by Anthropic and reached through your Google Cloud project, and it's billed through Marketplace. If your company has a spend commitment with Google Cloud, this usage counts toward it in the same way as anything else you buy there. However your other Marketplace purchases count toward the commitment, expect Claude usage to count that way too. The charges show up on your Google Cloud bill.